`Tab Context:` is the first line of the footer that the Claude API renders from a `browser_state` tab report in the browser use tool (`browser_toolset_20260801`). With two tabs open it looks like this:

```text
Tab Context:
- Executed on tab_id: tab-1
- Available tabs:
  • tab_id tab-1: "Documentation" (https://example.com/docs)
  • tab_id tab-2: "Pricing" (https://example.com/pricing)
```

Each open tab gets one line, and none of those lines ends in `(current)`. The `Executed on` value is the `tab_id` that the call passed as input, or the active tab if it passed none.